Enterprise Search connects an organization's internal knowledge bases and documents to Claude so that Claude can give organization-specific answers. It supports various file formats and integrations. Within a Claude Enterprise deployment, Enterprise Search is one of the key enterprise features that users should understand, next to Projects, Artifacts and Skills, and admins include it in their enablement and training.